A developer at a film-equipment rental house assumes there will be a grace period. One of her two clusters hasn't moved to the new signer yet, and she plans to have the old one withdrawn today and finish the second cluster on Monday. The gear-availability assistant depends on a Claude Enterprise MCP tunnel.

No such delay exists. The moment a tunnel's certificate authority (CA) is revoked, requests fail on any install still using it, and her second cluster would be one. The failures last until one of two things happens: an Owner adds that CA to the tunnel again, or she replaces the CA on the affected install. The replacement procedures avoid the outage by revoking late. Each install serves the new certificate, a tool-call test passes, and then an Owner revokes the old CA under **Certificates**.